While writing tests for an invoice-sorting agent, a developer mocked only two cases: the tool runs or the tool is blocked. Then a live session sat waiting, and nothing in her code answered it.

Under the `auto` permission policy in Claude Managed Agents (beta, header `managed-agents-2026-04-01`), the server evaluates each tool call and reaches one of three results, so her tests need a third case:

- **Allowed:** the server determines the call is safe and lets it through, as `always_allow` would.
- **Denied:** the server evaluates the call as high-risk and refuses it. Your client cannot override this.
- **Paused:** the server reaches no determination, and the call waits for your approval, as under `always_ask`.

For a paused call, the tool-use event has `evaluated_permission` set to `"ask"`. Answer it with a `user.tool_confirmation` event that carries the event ID in `tool_use_id` and a `result` of `"allow"` or `"deny"`.